CAC, LTV and CAC payback period are defined in the `unit-economics` skill of Anthropic's private-equity plugin (anthropics/financial-services). CAC (Customer Acquisition Cost) is total sales and marketing spend divided by new customers acquired. LTV (Lifetime Value) is (ARPU × Gross Margin) / Churn Rate, where ARPU is average revenue per user. CAC payback period is the number of months needed to recover acquisition cost. The skill's target for healthy businesses is an LTV:CAC ratio above 3x, and it asks for blended figures as well as a breakdown by customer segment: enterprise, SMB and mid-market.